In "AI in career planning," a lesson in Claude Academy's AI Fluency for Students course, skill building is the area where AI acts as a coach for developing specific capabilities. The lesson sets two requirements for it: the student needs specific goals, and the student needs to practice actively. Passively consuming what the AI produces does not meet those requirements.